**Glossary for reading Claude agent code written with the Anthropic Python SDK**

**Tool use.** This is the feature that is also called function calling. The Python SDK offers helpers so that a tool can be defined and run as a pure Python function.

**`@beta_tool`.** This decorator comes from `from anthropic import beta_tool`. It reads two things from the function beneath it, the signature and the docstring, and produces the tool schema from them.

```python
from anthropic import beta_tool


@beta_tool
def count_words(text: str) -> str:
    """Count the words in a piece of text.

    Args:
        text: The text to measure
    """
    return str(len(text.split()))
```

**Tool runner.** `client.beta.messages.tool_runner`, in the client's `beta` namespace, returns an object to loop over. One iteration equals one API request. If a response calls one of the tools that the runner was given, such as `count_words`, the runner invokes it and hands the result to the model on the next iteration.

**SDK toolsets.** These are the means of running the browser use tool or the computer use tool from the Python SDK.

**`usage`.** This property of a `client.messages.create()` response gives the exact token usage of that request. Printing `message.usage` shows a `Usage` object with both directions, for instance `Usage(input_tokens=25, output_tokens=13)`.

**`_request_id`.** Most SDK methods return an object with this property, whose value is taken from the `request-id` response header and looks like `req_018EeWyXxfu5pfWkrYcMdjWG`. Include it whenever you report a request to Anthropic. It is read on the top-level object.

**Underscore prefix.** In this SDK, a property, method or module that starts with `_` is private unless documented otherwise. `_request_id` is one such documented case and is public.